A sales development rep has just joined a team that runs its outbound email through Reply.io. His manager suggests connecting the account to Claude, and he wonders what Claude will actually be able to see once he does, and whether he needs some separate login.

With Reply.io MCP for Claude, the marketplace plugin that links a Reply.io account to Claude, he signs in with his existing Reply account. Claude then works with the same data he already has access to. The sequences, contacts and inbox threads that are available to him in Reply.io are the ones Claude works with when he asks it to pull stats or update a contact. The connection follows his own Reply sign-in, so the scope of Claude's data matches his.